Is there a way to let Claude look things up in ChEMBL? I saw something in the Claude marketplace just called "ChEMBL" and wasn't sure what it does.

That listing is the ChEMBL Connector, and its purpose is to give Claude access to the ChEMBL Database. The marketplace shows it under the short name "ChEMBL" with the tagline "Access the ChEMBL Database" and an "Add to Claude" button. The database it opens up to Claude is a manually curated collection of bioactive drug-like compounds, holding quantitative binding and functional data against biological targets. The listing names six tools for the connector, among them `compound_search` and `target_search`.